A furniture maker's assembly-instructions generator runs on Claude Models on Google Cloud (Google managed). The bucket for safety records is in place, and the developer is ready to note "nothing retained" beside Claude Opus 5.6 on the launch checklist.

One step comes first: asking the Anthropic account team to confirm Zero Data Retention (ZDR) for Claude Opus 5.6 before relying on it. That advice holds even with a bucket. On this platform, Enterprise Frontier Safeguards (EFS), the beta ZDR offering, might not write Claude Opus 5.6 data to the customer's bucket, and eligible customers can qualify for ZDR on the model without a bucket at all.

The Anthropic account team is also the route for getting EFS access on this platform. An organization that has a Business Associate Agreement (BAA) with Anthropic can't currently get EFS there.